When a gym chain cancels its subscription to a class-schedule copywriter, the vendor's offboarding script deletes the account and archives the data. The chain's Claude organization, which had been paying for the tool's Claude usage, is still attached.

That attachment is a Linked billing connection, part of the Claude Platform OAuth beta. It ties the customer's Claude organization to the user profile that represents the customer in the vendor's organization. There are three usual ways to end it:

- The gym chain unlinks the app.
- An Admin of the vendor's organization unlinks the customer in the Claude Console.
- The vendor's back end ends the connection through the API, which suits an offboarding script.

Less common causes can end a connection as well. Whatever the cause, the Claude API refuses requests billed to that customer once the connection has ended.